**Local work on an inaccessible project**

Consider an engineer working on their own laptop for a project that has been deleted, belongs outside the organization, or is another person's private project. Because the engineer can't open that project, some of the Claude Code or Cowork usage isn't credited to it. The Usage and Cost Analytics API's beta report grouped by project and project tag (header `analytics-usage-cost-2026-08-24`) places that usage in a row with no project ID, which has no tag value either.